**`CLAUDE_CODE_USE_BEDROCK` in commerce-agents**

`CLAUDE_CODE_USE_BEDROCK=1` is the required environment variable for running the Agent SDK runtimes of Anthropic's commerce-agents repository on the AWS Bedrock Invoke API. With it set, credentials come from the AWS standard chain and models are named by inference-profile ids. `ANTHROPIC_BEDROCK_BASE_URL` may also be set but is optional.

```python
from shopping_agent_sdk import make_options

options, toolset = make_options()
options.env.update({"CLAUDE_CODE_USE_BEDROCK": "1", "AWS_REGION": "us-east-1"})
options.model = "us.anthropic.claude-sonnet-5-5"
```